**What exactly is a "batch request" in the Claude Message Batches API limits, and when does one stop taking up room in the queue?**

A batch request is one part of a Message Batch, not the batch as a whole. You can create a single Message Batch holding thousands of batch requests, and every one of them counts toward the limit on batch requests in the processing queue. A batch with 5,000 batch requests therefore uses 5,000 of your queue allowance rather than one.

Each batch request remains in the processing queue until the model has successfully processed it. To work out how close you are to the limit, add up the batch requests still awaiting successful processing across all your batches.